Giving an agent a procedure it can find and follow takes three moves in Anthropic's guidance. First, write a file named SKILL.md with a name, step-by-step instructions, and a description covering both what the skill does and when to use it. Second, add whatever scripts or reference files are needed. Third, install the folder in a place where the agent can find it. The resulting folder is an Agent Skill.